A retailer sends all outbound traffic through its own proxy. After an update to Claude Desktop, store planners report that some turns in the Claude tab fail. The company's inference provider is Claude Platform on AWS, and the platform engineer suspects the proxy's filtering rules.

The proxy is worth checking. In Claude Desktop 19.39161.1 or later, a Claude-tab session in **Manual** mode asks the inference provider to review Claude's shell commands and the sub-agents it starts. If the proxy refuses requests that ask for this review, turns in the Claude tab can fail. The fix is to configure the proxy to forward every Claude Desktop request unchanged. Disabling the review isn't an alternative, because no Claude Desktop setting turns it off, including setting `autoModeEnabled` to `false`.